A fix prepared from an old copy of a file can wipe out someone else's newer edit. To prevent that in a Claude Managed Agents memory store (public beta, persistent text files for agents), read the memory, then send its hash along with the corrected text. The Python SDK version:

```python
mem = client.beta.memory_stores.memories.retrieve(memory_id, memory_store_id=store.id)

client.beta.memory_stores.memories.update(
    mem.id,
    memory_store_id=store.id,
    content="CORRECTED: Always use 2-space indentation.",
    precondition={"type": "content_sha256", "content_sha256": mem.content_sha256},
)
```

A stale hash makes the request fail with `409` (`memory_precondition_failed_error`). This guard is the `content_sha256` precondition of `memories.update`.